**Minimal cURL call to `/v1/organizations/analytics/usage_report`**

`GET /v1/organizations/analytics/usage_report`, the legacy Claude Enterprise token usage report in the Claude API, can be called with one query parameter, the required `starting_at`:

```bash
curl -G https://api.anthropic.com/v1/organizations/analytics/usage_report \
    -H 'anthropic-version: 2026-10-21' \
    -H "Authorization: Bearer $ANTHROPIC_API_KEY" \
    -d 'starting_at=2026-09-01T00:00:00Z'
```

The key in `$ANTHROPIC_API_KEY` needs the `read:analytics` scope, and the organization has to be on a Claude Enterprise plan. Because this report is legacy, new integrations should be built on `GET /v1/organizations/analytics/usage` rather than on this call.